To check whether a given service is protected against connections from outside Claude accounts using company email addresses, a Claude Enterprise admin can open Organization settings > Organization and access, where the current connector list is shown. If the service is missing, the route is a request to Anthropic's support team for additional connectors. That list defines which connectors fall under the setting named "Restrict verified-domain connectors to your enterprise."